Marketplace validation is the Plugins API check that a Claude Enterprise organization runs on marketplace content before connecting it; a marketplace is a container of plugins. Two endpoints perform it: `POST /v1/organizations/plugin_marketplaces/validate_repository` and `POST /v1/organizations/plugin_marketplaces/validate_archive`. Either `read:plugins` or `write:plugins` is enough to call them. A key whose only scopes are `read:org_audit`, `read:compliance_org_data` or both is not granted validation, and it cannot make any write either.